Having just set up sign-in without a stored key, Ingrid watches her security workflow stop with a 401 before any scanning begins.

When the Claude Security GitHub Action's step "Get the Claude API token" fails, the reason is in the Claude Console's Authentication events tab. Two patterns are telling:

- No entry after a 401 usually means a wrong rule ID. The federation rule ID is set in the input `anthropic_federation_rule_id`.
- `match_subject_prefix` means a wrong subject pattern.

Ingrid finds no entry, so she checks the rule ID first.

Teams on Microsoft Foundry have a different signal. The error `AADSTS70025` at `azure/login` means the application has no federated credential. The log of that step prints the subject that it sent.